**I'm new to fallback credit. My retry body is identical to the refused request, yet I see reasons like `invalid_target_model` and `wrong_workspace`. What else can go wrong?**

The model, the place you retry from, or the token check itself can be the cause. Fallback credit (beta) gives a refused Claude request a token to redeem on another model, and `usage.fallback_credit` explains a failure through `reason`. `invalid_target_model` means your chosen model isn't a permitted fallback for this particular refusal, so switch to a permitted one. `wrong_organization`, `wrong_workspace`, and `wrong_platform` mean the token was issued somewhere else, so retry from where the refusal came. `temporarily_unavailable` means the token couldn't be checked, and sending the same request again is the fix. Each fix has to land within 5 minutes of the refusal.